**Q: In a Claude Code mod, can a hook tweak a tool's arguments or rerun a tool that failed?**

A `tool.call` hook can do both through `next`, the function that passes the event on toward the permission check and the tool.

To change the call, pass changed arguments to `next` in a modified copy of the event:

```javascript
on('tool.call', { tool: 'Bash' }, async ($, e, next) => {
  return next({ ...e, command: e.command.trim() })
})
```

To retry the call, call `next(e)` again. A hook that sees `isError` on the first result can run the tool a second time and return that second result:

```javascript
on('tool.call', { tool: 'Bash' }, async ($, e, next) => {
  const first = await next(e)
  if (first.isError) return next(e)
  return first
})
```